Tattoo artists are picky about their portfolio sites, and they keep rejecting drafts from a generator built on Claude Opus 4.6 as "machine-made." The developer cannot turn that complaint into instructions.

Anthropic's sample `<frontend_aesthetics>` snippet, written for the system prompt, spells out what the complaint usually covers. It names four marks of generic AI-generated design for Claude to avoid:

```text
Avoid generic AI-generated aesthetics:
- Overused font families (Inter, Roboto, Arial, system fonts)
- Clichéd color schemes (particularly purple gradients on white backgrounds)
- Predictable layouts and component patterns
- Cookie-cutter design that lacks context-specific character
```

Two items name specifics: the fonts Inter, Roboto, Arial and system fonts, and purple gradients on white. The other two concern structure and fit, meaning layouts and components a visitor can predict, and designs with no character drawn from their context. The developer puts the snippet in the generator's system prompt and uses the four lines when reviewing drafts.